Build-pooled means are a remedy for high build variance when hill-climbing an eval for a Claude-powered app whose tuned prompt stochastically generates the scored artifact. Each variant is built K times, and variants are compared on means pooled across their builds. The approach is called for when the spread across unchanged-prompt rebuilds exceeds a plausible one-edit effect. The alternative is to move the lever, the thing being tuned, closer to the score. More reps over a single build cannot reveal build variance.